**Zoom error code 3001: missing permission**

Code `3001` with HTTP 403 signals a missing permission when the Zoom REST API returns this body:

```json
{
  "code": 3001,
  "message": "This user is not allowed to access this resource."
}
```

For this message, the Zoom plugin's common-errors reference in Anthropic's knowledge-work-plugins repository advises verifying that the user has an appropriate role (Admin or Owner), checking whether the endpoint requires admin-level scopes, and using an account-level scope, for example `meeting:write:admin` instead of `meeting:write`.